Anyone can sit in on a Model Context Protocol (MCP) meeting, speak at it, leave a comment on a pull request or file an issue without being invited and without holding a role in the project. Before attending, a newcomer should look up the meeting on meet.modelcontextprotocol.io and read the Antitrust Policy. These open meetings belong to MCP's working groups and interest groups, the bodies into which work on the protocol is divided.